After sending a request with tools, an application has to decide between running a tool and treating Claude's reply as finished. If a tool is wanted, it needs the tool's name, its arguments and the call's identifier, all found on one block of the reply's content. Python code in the Claude Cookbook's Pydantic recipe of April 12, 2024 makes the decision by comparing `stop_reason` with `"tool_use"` on the `message` returned from `client.messages.create`, and falls back to that first message otherwise.

```python
if message.stop_reason == "tool_use":
    tool_use = next(block for block in message.content if block.type == "tool_use")
    print(tool_use.name, tool_use.input, tool_use.id)
else:
    response = message
```